**Q: My morning job pulls plugin analytics. Sometimes a recent date errors out, and numbers I stored earlier in the week no longer match what the API returns. Is that a bug?**

Both behaviors are expected from the Claude API's Get Plugin Usage endpoint, `GET /v1/organizations/analytics/plugins`. Data is typically available with a 1-day lag, though the lag varies by query. When you request a date that is too recent, the error names the latest available day, so your job can retry with that day.

Published figures also aren't final right away: they may be revised by a few percent over the following days. If you store results, refetch recent days to pick up those revisions.